**The Claude Apps Gateway: An Overview**

Anthropic introduced the Claude apps gateway for Amazon Bedrock and Google Cloud on June 29, 2026, and said it was available at announcement. The gateway is a self-hosted control plane for Claude Code: the organization runs it on its own infrastructure and uses it to manage how developers sign in, which settings they get, and where their requests go.

Anthropic lists four things that the gateway gives an organization using Claude Code:

1. Corporate SSO (single sign-on) login
2. Centrally enforced policy
3. Role-based access
4. Per-user cost attribution

The deployment has two parts. One is a single stateless container deployed on Linux. The other is a PostgreSQL database that backs the container.

Self-hosting comes with a rule about data flow. The gateway sends neither inference traffic nor usage data to Anthropic unless the organization configures it to use the Claude API. That configuration choice is the condition under which the rule changes.

The June 29, 2026 announcement also addressed developers of other gateways. Anthropic wrote: "We're also publishing the protocol the gateway uses, so other gateway developers can implement the same features."